**`runner.until_done()` as a background task**

`runner.until_done()` drives the Claude Managed Agents session tool runner, the Python SDK helper that executes allowed custom tool calls. It is scheduled with `group.create_task` inside an `asyncio.TaskGroup`, which needs Python 3.11+, so that it runs concurrently with `follow_session`, the developer's own event loop. The task is cancelled as soon as that loop returns. For this reason `follow_session` must keep reconnecting until the turn is over.

```python
async with asyncio.TaskGroup() as group:
    running = group.create_task(runner.until_done())
    await follow_session(client)
    running.cancel()
```